Andre's company runs Claude Code cloud sessions on its own hosts and also operates a self-hosted Agent Proxy, whose `https://` URL runners receive through `--agent-proxy-url`. For one group of machines, he wants credentials that remain usable without that proxy.

The self-hosted runner is the process that executes sessions in a self-hosted environment, a public beta on Team and Enterprise plans. Its `--no-agent-proxy-session-tokens` flag makes the runner register directly. The runner and its sessions then hold tokens that also work without the self-hosted Agent Proxy.

```bash
claude self-hosted-runner \
  --environment-secret-file /etc/runner/secret \
  --agent-proxy-url https://agent-proxy.example.com \
  --no-agent-proxy-session-tokens
```

The option is off by default. In a deployment configured through variables, Andre sets `SELF_HOSTED_RUNNER_NO_AGENT_PROXY_SESSION_TOKENS=1` to turn it on.